**Timeline: Claude Corps Cohort 2 for host organizations**

A host organization is one that takes on a Claude Corps fellow. For organizations that applied to be hosts, Anthropic, CodePath and Social Finance laid out the Cohort 2 schedule in the on-demand webinar "Claude Corps Cohort 2: How to Become a Host Organization". Besides the timeline, that webinar walks through the revised intake interview process, selection and matching, and the agreements and grants. According to the webinar, the journey begins with intake in October and ends with Basecamp and the fellow's start in late February 2027.

- **October 12:** The revised intake interview was scheduled to open on this date. The webinar addresses who should complete the interview, what it covers, and how to prepare before it opens.
- **October 23:** The intake interview was scheduled to be due.
- **Late February 2027:** The timeline reaches Basecamp and the fellow's start at the host organization.

Cohort 2 also includes selection and matching, the process through which a host organization meets fellows and is matched with them. The timing of those decisions, and the way they are reached, is one of the topics that the webinar explains.

The intake interview is described as revised for this cohort. The invitation to the webinar told applicants that "A lot has changed since you applied to host Claude Corps fellows".